**Reference card: typed commands around the code-modernization pane**

The code-modernization plugin for Claude Code has an early-access live pane. These commands control it or work alongside it.

**`/modernize-panel`** toggles the pane from the keyboard, and it works on a legacy tree before any analysis has run. In a workspace with nothing to display, the pane reports that and points to `/code-modernization:modernize` as the command to type. The `panel` option set to `command` makes the pane wait for a request; set to `off`, it removes both the pane and the bar above the prompt.

**`/modernize-review-pane`** opens the deck of business-rule cards. From an empty prompt the keys are:

| Key | Action |
|---|---|
| `1` | Confirm the rule |
| `2` | Mark it wrong |
| `3` | Send it to discussion |
| `4` | Go back |
| `5` | Skip |
| `6` | Show the cited legacy lines |
| `7` | Take a verdict back |
| `0` | Close the deck |

**`/code-modernization:modernize-review <system> [flagged|p0|all]`** is the plugin's own review command for people who have no pane. It poses the same questions through pop-ups, writes the same `RULE_REVIEWS.json` and `RULE_REVIEWS.md`, and can store the reviewer's words as a `note`. The deck displays that note, preserves it when a new verdict is recorded, and rereads the file before each write so that the command's entries survive.

**`/modernize-sign [name, role]`** opens the sign-off dialog, as does the **sign the brief** button. It completes the brief's approval block with the approver, the time, and the scope (Phase 1 or the full plan), and leaves the rest of the file as it was.